# Anatomy of a lucky pass in a Claude cost-reduction search

An eval-driven search for a cheaper Claude setup tests cells, each a model tier at an effort level, against a quality floor. A cell that passes becomes the incumbent, and its cost, c*, decides which other cells are still worth running. One noisy result can therefore redirect the whole search.

**How the damage unfolds**

1. A cell clears the floor narrowly on a single repeat and is promoted.
2. Its cost becomes c*, and the true winner is pruned.
3. The tier below fails. That feels like confirmation, but it says nothing about whether the pass above was real.
4. The final confirm exposes the error, by which time the pruned cells are gone.

Step 1 is realistic. In one measured search, a winning cell scored 11 of 20 on one repeat and later drew 6 of 20 with nothing in the configuration changed.

A false fail is far cheaper: the walk moves one cell right, to higher effort.

**The safeguards**

The noise bar is the run-to-run spread measured from baseline repeats. Any result whose distance from the floor falls inside it is repeated, whichever side it landed on. A narrow pass needs n >= 2 before it is promoted and c* moves. A narrow fail is re-tested before the walk steps right on its account.

Both safeguards assume a floor that holds still. It is registered before round 1 with its rationale written down, for instance as the baseline's best repeat. Reading the baseline mean after the fact and calling it the floor is not allowed.